**Skills listed in the Zoom plugin's meeting-bots guide**

The meeting-bots guide in the partner-built Zoom plugin for Claude lists four plugin skills for building a bot that joins Zoom meetings:

- `meeting-sdk/linux` covers the visible bot join flow, raw recording and raw media access.
- `zoom-rest-api` covers meeting lookup, retrieval of OBF/ZAK tokens used for joining, and optional cloud-recording settings.
- `zoom-webhooks` is optional and applies when Zoom-managed cloud recordings are to be downloaded after the meeting.
- `zoom-rtms` is the alternative for invisible media access.